**We're moving plugin tool permissions to `policy-only` entries. Safe to delete `orgPluginSettings` now? Some Claude Desktop on 3P devices haven't updated yet.**

Keep it for now. A `policy-only` entry in `managedMcpServers` sets a plugin server's tool policy and takes priority over `orgPluginSettings`, but an older version of Claude Desktop on 3P drops the entry and applies `orgPluginSettings` instead.

Two precautions apply until all devices are updated. Keep the same permissions in `orgPluginSettings`, so that older devices enforce them too, and do not deploy a `managedMcpServers` list made up only of `policy-only` entries.